Committing MCP server entries to a repository became possible in Claude Code, Anthropic's terminal coding tool, once servers could be added to .mcp.json files. A user added the servers to such a file and then committed it to the repository. The mechanism for this was a new MCP scope named "project", which arrived in release 0.2.50, after the previous "project" scope had been renamed "local" in 0.2.49.